# Following a Compaction Summary Through the Messages API

Where does the summary go when Claude compacts a conversation? Tracing one request answers the question and shows what the data handling terms of threshold compaction describe. Threshold compaction is the automatic form of compaction: the developer sets a token trigger, and the API summarizes older context partway through a request once that trigger is reached.

**Step 1: the request opts in.** The client calls `/v1/messages` and includes `context_management`, with a `compact_20260112` edit in its `edits`. Because the feature is in beta, the request also carries the header `compact-2026-01-12`. Headers of this kind exist to open up experimental features and new model capabilities ahead of their arrival in the standard API.

**Step 2: the server checks the count.** The API detects when input tokens reach the trigger, which is 150,000 unless the developer chooses another value of 50,000 or more.

**Step 3: the server writes the summary.** The model named in the request produces it. No option exists to assign a different model to this step.

**Step 4: the result returns to the client.** Server-side compaction results are delivered in the API response and are round-tripped statelessly through it.

The endpoint from step 1, `/v1/messages` used with `context_management`, is the one that the feature's data handling terms name. Under those terms, threshold compaction qualifies for zero data retention, subject to restrictions on Covered Models, and it does not qualify for HIPAA.